A research software engineer reading a colleague's run notices that the first three rounds sent out at most four questions each, while the fourth sent ten. He suspects a bug.

This is the default behaviour of `/math-proof:siege`, in the math-proof plugin for Claude Code. A round's cap on queries is the WAVE setting (default 4) before round ESC_ROUND (default 4), and the WAVE_DEEP setting (default 10) from ESC_ROUND on. The cap fills the `{CAP}` slot of the judge's plan brief, and the same number must go into the check command of the `ledger.py` script, written SCRIPT:

```
SCRIPT check DIR {r} {CAP} {MIN_ROUNDS} {attempt}
```

The two must match: passing WAVE in round ESC_ROUND or later would silently set part of the wave aside.